A `404` on a credential ID that used to work can mean that a person replaced the secret in claude.ai, which assigns a new ID. Look it up by listing what the Claude Tag Bundle holds. Rotation through the Claude Tag API, a beta for Claude Enterprise organizations only, leaves the ID unchanged. The lookup in Python is the credentials `list` method:

```python
client = anthropic.Anthropic()

credentials = client.beta.organization.claude_tag.bundles.credentials.list(
    "capp_011CZkZjLP1cWxj5EtMmdgbq"
)
for credential in credentials:
    print(credential.id, credential.display_name)
```